`actor` and `source` are two objects in the prompt frame that Inference hooks (Claude Enterprise only) post to your AI security server before inference. `actor` names the principal: its `type` is `"user"`, and `id`, `email_address`, and `groups` can each be null. The `id` is stable across requests for the same account. `source` gives the Claude product in `application` and the kind of app in `client`.

```json
{
  "actor": {
    "type": "user",
    "id": "user_01AbCdEfGhIjKlMnOpQrStUv",
    "email_address": "alice@example.com",
    "groups": [{ "name": "Finance" }]
  },
  "source": { "application": "claude-ai", "client": "web" }
}
```